Which models can click through a website, read its accessibility tree, and take screenshots when your requests go through the Messages API on Amazon Bedrock (bedrock-runtime)? The choices are Claude Haiku 5.5, Claude Sonnet 5, Claude Sonnet 5.5, Claude Sonnet 5.6, Claude Opus 4.8, Claude Opus 5, Claude Opus 5.5, Claude Opus 5.6, Claude Fable 5, Claude Fable 5.1, Claude Fable 5.2, Claude Mythos 5.1, and Claude Mythos 5.2. The feature behind those abilities is the browser use tool, whose calls your application executes against its own browser automation.